# Code Review: A Cost Report for a Managed Agents Session with an Advisor

The submitted Python code reports spend for a Claude Managed Agents session (beta `managed-agents-2026-04-01`) whose agent has an advisor, a more capable model that it consults mid-turn on a separate thread. Here `client` is an `anthropic.Anthropic()` instance, `BETAS` is `["managed-agents-2026-04-01"]`, `thread` is a retrieved advisor thread, and `my_rates` is the team's hand-kept price table.

```python
# submitted
advisor = (thread.usage.input_tokens * my_rates["in"]
           + thread.usage.output_tokens * my_rates["out"])
total = client.beta.sessions.retrieve(session.id, betas=BETAS).usage
print("$", Decimal(total.list_cost.amount) + advisor)
```

**Comment 1: the price table is unnecessary.** Alongside `input_tokens` and `output_tokens`, the advisor thread's `usage` has `list_cost`, which prices those tokens at the public list price of the advisor model. Read it from the API and delete `my_rates`.

**Comment 2: the advisor is counted twice.** It is correct that advisor tokens bill in addition to the primary thread's. The session-level aggregate from `client.beta.sessions.retrieve(...).usage` has already absorbed them, though, in its token counts and in its own `list_cost`. Adding the advisor cost to that total overstates the spend.

**Comment 3: the unit is wrong.** `list_cost.amount` is an integer string in minor units of USD, not dollars. An amount of `"131"` is $1.31, so printing it behind a dollar sign inflates it a hundredfold.

```python
# revised
from decimal import Decimal

def usd(money) -> str:
    return f"${Decimal(money.amount) / 100:.2f}"

total = client.beta.sessions.retrieve(session.id, betas=BETAS).usage
print("this consultation:", usd(thread.usage.list_cost))
print("session:", usd(total.list_cost), "(advisor included)")
print("session tokens:", total.input_tokens, total.output_tokens)
```

The revision shows the consultation as a portion of the session total and labels it that way.